On-demand compaction (Claude API beta `compact-2026-09-04`) doesn't return an error status when it fails to write a summary. The response is a 200, its `content` is empty, and no `compaction` block appears. In place of `"compaction"`, the `stop_reason` is the one that the summarization call itself ended with. A status check alone therefore can't confirm that a summary exists.